Code that needs the ID of a Managed Agents session it has just deleted will find two candidate fields in the response from the Claude API's beta Delete Session endpoint. One of them, `id`, is marked deprecated and points callers to the other. The field to read from the returned `BetaManagedAgentsDeletedSession` object is therefore `session_id`.

```json
{
  "id": "sesn_011CZkZAtmR3yMPDzynEDxu7",
  "session_id": "sesn_011CZkZAtmR3yMPDzynEDxu7",
  "type": "session_deleted"
}
```